`repositories.retrieve(bundle_id)` and `repositories.update(bundle_id, **params)` are beta methods of the Anthropic Python SDK, located under `client.beta.organization.claude_tag.bundles`. The first fetches a Claude Tag bundle's repositories through GET /v1/organizations/claude_tag/bundles/{bundle_id}/repositories. The second modifies them through a POST to the same path. Each call hands back a `BetaClaudeTagBundleRepositories` object. The code assumes that `client` is an SDK client, `bundle_id` names an existing bundle and `params` contains the request parameters.

```python
repos_api = client.beta.organization.claude_tag.bundles.repositories

before = repos_api.retrieve(bundle_id)
after = repos_api.update(bundle_id, **params)
```